**The `status` field on a Claude API `tool_result`**

`status` is an optional field of the `tool_result` block, the block that answers one of Claude's tool calls. It supports async tool calls. With it, an application replies to a slow custom tool's call while the tool is still working, then delivers the actual result afterward in another `tool_result` block. The field is one part of the setup, since async calls place further requirements on the request and on the application's tool loop.